**Q: Vaults have `Delete` in the Go client, so surely `client.Beta.Deployments.Delete` exists too. Why is it undefined?**

It is undefined because deployments have no such method. The beta `client.Beta.Deployments` service in the Anthropic Go SDK (anthropic-sdk-go) offers `New`, `Get`, `Update`, `List`, `Archive`, `Pause`, `Run` and `Unpause`. You are right that `client.Beta.Vaults` includes `Delete`, but the two services have different method sets.

What deployments do have is `Archive`, which takes a context, the deployment ID, and an `anthropic.BetaDeploymentArchiveParams` value.

```go
dep, err := client.Beta.Deployments.Archive(ctx, deploymentID, anthropic.BetaDeploymentArchiveParams{})
```

That call sends `POST /v1/deployments/{deployment_id}/archive` and returns `*anthropic.BetaManagedAgentsDeployment` together with an error.